**Is there some verbose flag that makes the Claude API say *why* it refused my SPIRE workload's token? All I see is `Authentication failed`.**

Look in the Claude Console instead of the response. When a Workload Identity Federation exchange fails, the `401` `authentication_error` with the message `Authentication failed` is opaque. The deny reason is on the authentication history page at `https://platform.claude.com/keys/workload-identity?tab=history`.

Since you run SPIRE, compare two strings while you are there: the `jwt_issuer` setting on SPIRE Server, which becomes the token's `iss` claim, and the URL you registered as the federation issuer with Anthropic. A mismatch between them is the most common SPIRE-side cause of this error.